A plant manager at a shop that builds parts to order spends her week on the same few jobs. She prices incoming work, writes up parts that failed inspection, chases the cause of a stopped machine and puts together the figures for the start of the day. She wants one tool that covers these without replacing her existing systems.

Claude for Manufacturing, an Anthropic plugin in the claude-plugins-official GitHub repository, is aimed at that work. It has skills for quoting make-to-order jobs, writing nonconformances and 8Ds, diagnosing breakdowns and reporting the morning numbers. All of them rest on one dataset, joined from the systems and exports the plant already has. She installs it from the Claude plugin directory and says "set us up". The plugin is a reference implementation, provided AS IS without warranty, and it is not actively maintained.